A scientist employed by a drug sponsor helped design a study and asks whether his name can appear on the paper. Anthropic's clinical-trial-protocol skill, from the life-sciences repository, bases authorship on the four criteria of the International Committee of Medical Journal Editors (ICMJE):

1. Substantial contributions to conception/design or to data acquisition/analysis/interpretation
2. Drafting the manuscript or revising it critically for intellectual content
3. Final approval of the version to be published
4. Agreement to be accountable for all aspects

Investigators and key contributors are eligible. Sponsor representatives such as this scientist may be co-authors if they meet the ICMJE criteria. Should an investigator object to his inclusion, the skill's policy says that authorship disputes are resolved by the steering committee or the principal investigator (PI).